A few hundred lines of code, in whatever language the project already uses, is the size set for the runner that tests a shopping or merchant agent. Step 2 of the commerce-builder plugin's `/author-commerce-evals` command has Claude write it in four stages: live executor, scorers, judge, then replay and baseline. The scorers map directly onto the case format, with a separate function for every `expected` field, and they operate on an outcome that has already been recorded.